An `errors.jsonl` file sits beside `results.jsonl` in an eval harness for the Claude API and receives every attempt that never produced a scorable output. Each entry is labeled with a failure class: harness/serving error, timeout, or served-model mismatch (the request was served by a model other than the one asked for). These attempts stay out of `results.jsonl` for three reasons. There they would take up the `(case, rep)` slot that identifies one repetition of one case, they would block resume, and they would score plumbing as a model failure.